A team running a museum audio-guide service generates short exhibit blurbs and has always told Claude explicitly not to reason first. The request works on Claude Opus 4.8, but the same request sent to Claude Fable 5.1 comes back from the Claude API as a 400.

The difference lies in how each model treats this field:

```json
{"thinking": {"type": "disabled"}}
```

Claude Opus 4.8 and Claude Opus 4.7 accept it. Claude Fable 5, Fable 5.1 and Fable 5.2 reject it with a 400. For the three Fable versions, the fix is to leave the `thinking` parameter out of the request entirely. If the guide service routes traffic to both families, its request builder can include the disabled setting for Opus 4.8 or 4.7 and must skip the `thinking` key for any of these Fable models.